**Troubleshooting input tokens on the Claude API**

**`count_tokens` rejects my request after I added tool search.**
The tool search tool, which loads deferred tool definitions on demand, is a server tool, and the `count_tokens` method does not accept server tools. Get the input size from a real but minimal request instead. In the Python SDK, where `MODEL`, `SYSTEM`, `deferred_tools` and `messages` are your model string, system prompt, tool list and conversation:

```python
usage = client.messages.create(
    model=MODEL,
    max_tokens=1,
    system=SYSTEM,
    tools=deferred_tools,
    messages=messages,
).usage
print(usage.input_tokens)
```

**Claude is not calling the right tools.**
Resist adding a "here are your available tools" paragraph to the system prompt. Edit the tool definitions: give each tool a sharper name and a description that does not overlap with any other. This typically resolves the problem at no extra token cost.

**A simple photo uses thousands of tokens.**
Images and PDFs are tokenized by pixel area, at roughly one token for each 28×28 patch. Resolution sets the cost, and the amount of information in the picture does not, so a plain photo at high resolution is still expensive.

Downscale before sending, to the lowest resolution your task actually needs. A safe default is 1280×720, which holds every image to about 1,200 tokens. With Pillow:

```python
from PIL import Image

photo = Image.open("assets/damage_photo.jpg")
thumb = photo.copy()
thumb.thumbnail((1280, 720))
```

In the Claude Cookbook's cost optimization example (August 9, 2026), which used Opus as its default model, the raw claim photo cost about 4,000 tokens. A 4x downsample still let the model answer whether the bumper was dented.